**Q: Is Priority Tier capacity measured in requests per minute, or as one combined token budget?**

Neither. A Priority Tier commitment on the Claude API fixes two separate amounts: a number of input tokens per minute and a number of output tokens per minute. Anthropic checks both when deciding whether a request gets Priority Tier, the legacy service tier that's handled ahead of other traffic.

The split shows up in the response headers returned when you send `service_tier="auto"` to a model covered by your commitment:

```text
anthropic-priority-input-tokens-limit: 10000
anthropic-priority-input-tokens-remaining: 9618
anthropic-priority-output-tokens-limit: 10000
anthropic-priority-output-tokens-remaining: 6000
```

Input and output each have their own limit and their own remaining count, so monitor them individually. These commitments can no longer be purchased; organizations that already hold one can use it through the contract end date.